**Limiting policy that a host application passes to Claude Code**

Policy for Claude Code can come from the application that embeds it, in addition to the Claude apps gateway, an MDM policy or a local `managed-settings.json`. Claude Desktop is one example of such an embedding host. An administrator who wants to constrain what a host supplies has the `allowManaged*Only` locks for that purpose. The channel that the host uses to hand over its policy is the SDK option named `managedSettings`.